**Q: My Claude Managed Agents session spun up helpers that I never created. Where did they come from, and what tools do they have?**

Those are inline agents. An inline agent isn't saved anywhere: the agent your session runs, or a workflow (the background program it writes), defines one while handing out work. A workflow writes a system prompt for each inline agent it defines. The model, tools, MCP servers, and skills all come from the agent that the session runs. You saw them without opting in because, with the `multiagent_20261001` type, inline agents are on by default. Two switches control them: `subagents.inline_agents` for direct delegation and `workflows.inline_agents` for workflows. This is part of the Managed Agents beta, and Amazon Bedrock doesn't support the `multiagent_20261001` type.